Sales Analytics Agent, a Claude marketplace plugin for Salesforce pipeline reviews, has a skill and an included Salesforce server with different abilities. The skill only reads. The server, however, can also create, update and delete records that the user's account can edit. The plugin's listing says to block the server's write tools to enforce read-only access.